`created_at.gte` paired with `created_at.lte` is the only combination that accepts equal bounds on `GET /v1/compliance/apps/sessions/local`, the local session list of the Claude Platform Compliance API. With any other pairing, the upper bound (`created_at.lt` or `created_at.lte`) must be after the lower bound (`created_at.gte` or `created_at.gt`). Breaking the rule returns a 400 `invalid_request_error` that names both parameters, for example:

```text
created_at.lte must be at or after created_at.gte.
```

Send a later upper bound, or omit one of the bounds.